A help desk technician at a logistics company gets a ticket from Tomás, who was promoted to a planning team this morning. His directory group changed an hour ago, yet Claude Desktop still offers the old models. The technician is about to ask the device team to push a new profile to his laptop.

No push is needed. The company uses a bootstrap server, an HTTPS endpoint that returns each user's Claude Desktop configuration and maps directory groups to profiles. When a user moves between groups in the directory, the change is picked up at the app's next refetch, with no profile re-push to devices. The new configuration takes effect only when the user's app next launches, though. Once the refetch has happened, Tomás gets the planning team's settings by quitting Claude Desktop and opening it again.